With 600 test cases for a library cataloguing assistant open in an editor, a developer has reached row 38 and her attention is already slipping. She wants confidence in the whole set before comparing prompts on the Claude API, and reading straight through is her only plan.

Reading end to end suits an eval's harness and grader, which are code. It does not suit a case set of hundreds of items. Claude Platform's eval guidance says not to read every case inline and to work in three tiers instead:

1. Programmatic checks over the full set, done by a short script.
2. A close read of a stratified sample of twenty to fifty cases.
3. A per-case LLM auditor, one isolated model call per case, for sets beyond a few hundred items.

She closes the editor and starts with the script, then draws her sample and prices the auditor.